A regulatory affairs manager is drafting a trial protocol for an implantable device and wonders whether it will need long tables on lowering doses, as her colleague's oncology protocol did. With the clinical-trial-protocol skill from Anthropic's anthropics/healthcare repository, it will not. The skill generates Section 6.2 Dose Modifications, targeted at about 300 lines, only when the intervention requires dose modifications, as with complex chemotherapy, immunotherapy or targeted therapy with known toxicities. For simple interventions, devices, or fixed-dose drugs without modifications, Claude instead states: "No dose modifications are planned for this study. If unacceptable toxicity occurs, study intervention will be discontinued per Section 7." Her device protocol therefore gets that statement in place of the full subsection, while a complex chemotherapy protocol would get the full set of principles and tables.